# Questions and answers: low-level crashes in Claude Code

**The Claude Code install on my Mac ended with `Abort trap: 6`. What does it mean?**
That message, like `dyld: Symbol not found` and `dyld: cannot load`, shows that the binary is incompatible with your macOS version or hardware. Two forms identify an outdated macOS. One is a missing symbol that references `libicucore`:

```text
dyld: Symbol not found: _ubrk_clone
  Referenced from: claude-darwin-x64 (which was built for Mac OS X 13.0)
  Expected in: /usr/lib/libicucore.A.dylib
```

The other is the loader rejecting a load command:

```text
dyld: cannot load 'claude-2.1.42-darwin-x64' (load command 0x80000034 is unknown)
Abort trap: 6
```

**Will Homebrew get around it?**
No. Homebrew and other alternative methods download the same binary. The minimum for Claude Code is macOS 13.0, so check your version under Apple menu > About This Mac and update macOS if it is older.

**A session that was working exited with `Bus error`. Why?**
One cause is that Claude Code could no longer read its own executable from disk. The file may have been truncated, or deleted on network storage, while the session ran. Start a new session. For an install on network storage, use Claude Code's network-storage install procedure so that upgrades leave in place the binary that running sessions need.

**The crash report blames Bun. Is that accurate?**
Claude Code's runtime can print `panic(main thread): Bus error at address` and `oh no: Bun has crashed. This indicates a bug in Bun, not your code.` ahead of the shell's message. If the executable became unreadable, the unreadable file caused the crash, and it is not a Bun bug.

**Why did I get no report at all?**
The runtime may have been unable to read the code that prints the report.